**Q: We picked a Claude model where thinking can't be switched off. I'd like faster, cheaper calls, and honestly I don't want the reasoning text showing up either. What knobs do I have?**

Those are two separate goals. For cost and latency on a Claude model with thinking always on, turn down the effort level, set in the Claude API through `output_config.effort`. The `low` level minimizes thinking:

```json
"output_config": {"effort": "low"}
```

Leave the `thinking` field out, because `{"type": "disabled"}` gets a 400 `invalid_request_error` on these models.

Hiding the reasoning requires no work from you. Always-on models omit the thinking text by default, so if keeping it out of view is your only concern, the default already covers it.